**Q: I'm a little nervous here. Once a booking or shopping app is linked, Claude will go ahead and buy things without asking me, won't it?**

That isn't how Anthropic designed it. In its April 23, 2026 announcement about connectors, the links that give Claude access to outside apps on a user's behalf, Anthropic said that Claude suggests connectors and makes recommendations while the user stays in control of its actions. For bookings and purchases, Anthropic's wording was that "before it books or purchases something on your behalf, it's designed to check with you first."